**Do I have to send `x-api-key` when fetching project details?**

*I assumed every request to api.anthropic.com needed an `x-api-key` header. Is that also true for getting a project from the Claude Compliance API?*

For the Compliance API's "Get project details" endpoint, `x-api-key` is an optional header. The endpoint lists two headers: `anthropic-version`, a string, and the optional `x-api-key`. Anthropic's example request for this endpoint leaves `x-api-key` out and sends the compliance API key as a Bearer token in the `Authorization` header:

```bash
curl https://api.anthropic.com/v1/compliance/apps/projects/$PROJECT_ID \
    -H 'anthropic-version: 2026-10-21' \
    -H "Authorization: Bearer $ANTHROPIC_COMPLIANCE_API_KEY"
```

Here `$PROJECT_ID` holds the project's ID and `$ANTHROPIC_COMPLIANCE_API_KEY` holds your compliance key.